Tools in a self-hosted sandbox run with the permissions of your process, which makes their location matter when Claude Managed Agents (beta) is used through a cloud platform. Before going live, check what a tool call could touch from where it executes. Two targets should be unreachable from there, whichever cloud platform you are on: the credentials that the worker uses to authenticate with that platform, and the cloud metadata server.